A Claude API turn can break because of a filter that looks harmless: keeping only content blocks whose type is `thinking`. Such code silently loses a second kind of block that has to go back too. That kind carries encrypted data without text, and the API may return it when safety redaction covers part of the reasoning. It shouldn't be confused with the textless `thinking` blocks seen under `display: "omitted"`. Its type is `redacted_thinking`.